Before any diligence question is drafted, Claude collects the basics from the user. Is the meeting a site visit, an advisor check-in, a customer reference, an expert call or a management presentation? Who attends from the target company or third party? Does it span the whole business, or only the financial, commercial, operational or tech workstream? What have earlier meetings, the confidential information memorandum (CIM) and the data room already shown, and which specific issues need probing? Gathering these answers is Step 1 of the dd-meeting-prep skill in Anthropic's anthropics/financial-services repository.